A legacy MCP server that cannot serve a second concurrent request is awkward to inspect, because a legacy Streamable HTTP connection opens a standalone `GET` stream after `initialize` for notifications unrelated to any request. The MCP Inspector can leave that stream unopened so the server remains inspectable. Turn on **Suppress Notification Stream** under **Server Settings** to get this behavior. On modern (2026-07-28) connections the option is not applicable, as no such stream is ever opened there.